**When a server edits its tools between two turns**

Consider a calendar server that changes its tools while a user is ten turns into a chat. Any Model Context Protocol (MCP) server can do this at any time. A developer using the MCP connector in the Messages API can keep the tools that Claude receives from shifting mid-conversation by sending `mcp-client-2026-09-15` or `mcp-client-2026-11-21` as the beta header. The API then records each server's returned tools, and that record can be held fixed. This beta capability is called pinning the server's tool list.